The report-only-systems rules of the Claude for Financial Advisors plugin, which Anthropic wrote for portfolio systems that run reports but return no structured holdings, treat running a report as a job in the system rather than a read. Three instructions to Claude follow from that. It is to confirm with the advisor before running a report, to say roughly what the report will contain, and to say what is happening during the run rather than waiting in silence.